The **Admin** role in the Claude Console is one of the prerequisites for setting up customer-managed encryption keys (CMEK) on Claude Platform on AWS. Two more go with it. CMEK has to be turned on for your organization, and you need the AWS permissions `kms:CreateKey` and `kms:PutKeyPolicy`, which let you create AWS KMS keys and set their key policies. Those two permissions must apply in the AWS account that hosts your organization.